**Fetching more than 20 Claude Academy enrollments**

Twenty items per page is what a plain request for Claude Academy enrollments returns. To receive up to 1000 at once, or as few as 1, set `limit`. To continue past the first page, read the response's `next_page` value, which is a string token or null, and send the token as `page` in the following request. These optional parameters belong to List Academy Enrollments in the Claude API, open to Claude Enterprise organizations without HIPAA readiness through an Admin API key scoped `read:academy`.

```
GET /v1/organizations/academy/enrollments?limit=1000
GET /v1/organizations/academy/enrollments?limit=1000&page=<next_page token>
```